When a customer enters a verification code or completes a payment page away from the chat, the conversation needs some way to learn about it. In Claude Commerce Agents the host places a record on the session for the next turn to read, and that record is called an app event. A separate need arises for writes that the business's platform deduplicates. For those, the anthropics/commerce-agents backend guide says to combine the session id with a hash of the cart lines to derive an idempotency key.